Wonda, the Claude-powered AI coach that Blank Metal built for Wondr Health's weight management program, had to be trusted by two audiences at once. Anthropic's case study of the project calls this the hardest problem in the engagement. End users would have to trust Wonda in sensitive conversations, and Wondr's clinical team had to trust it enough to put it in front of those users. The persona and safety design addressed the first need, and the evaluation earned the second kind of trust.